An engineer is leaving a company that uses the Claude Enterprise plan, and he wants to know what a copy of his Claude work would hold. An owner has turned on "Allow members to export their own data", so he can run a data export from Settings > Privacy on the Claude web app or Claude Desktop.

On Team and Enterprise plans, a member's export includes the member's own chats and links to the artifacts they own. It does not include the contents of files he uploaded, and it does not yet have a separate folder for Claude Meetings (beta). His departure matters for the artifacts, since they appear only as links: after he leaves the organization, he may not be able to open them.